**`exp`, `nbf` and `iat` checks**

`exp`, `nbf` and `iat` are the time claims that Workload Identity Federation on Claude Platform checks in the JWT submitted for a token exchange. `exp` has to lie in the future, while `nbf` and `iat` have to lie in the past, and a 30-second skew window applies. If the clock on the workload host has drifted, Anthropic rejects a token that is valid in every other respect.